**Drift between sync runs: can hand edits to Claude's Slack settings be locked down?**

*Our repo is supposed to be authoritative, but colleagues tweak things manually between runs.*

Mostly, yes. Ask an organization owner to turn on Claude Tag read-only mode, which stops most manual changes between runs of your version-control sync. The sync itself keeps working, because read-only mode doesn't block API requests, including those your job sends through the Claude Tag API (beta, for Claude Enterprise organizations only).

The mode stops most manual changes rather than all of them, so each run should still compare every channel's stored values with your configuration and send the settings that differ.